**On-call handoff: two open plugin problems**

Both items concern organization-owned plugins in a `manual` marketplace, managed through the Claude Platform Plugins API.

**Item 1: skills not registered.** Create a version returned `503` with `error_code: "registration_pending"`, so the files were stored but registering their skills with claude.ai did not finish. I noted the stored ID from `details.plugin_version_id`, waited the time in `retry-after`, and sent the same request again. The first response had `x-should-retry: false` and the scan was still `processing`. Neither blocks that first resend.

The resend also returned `registration_pending`, this time with `x-should-retry: true`, so the server treats the failure as temporary. Wait for `retry-after` and upload again. Every upload stores another version, so I propose two more tries at most. If a response says `false`, stop and send support its `request_id`.

As a fallback, the previous version worked. Setting `served_version_id` to it makes the server register that version's skills again. It also pins the plugin with no way back, so agree on it with the team first.

**Item 2: scan results missing.** On the second plugin, every scanned version in the list reads `scan_unavailable` (hyphenated under the `ce-plugins-2026-09-01` beta). Results might simply be unavailable, so do not upload. Reread the version and the list every few minutes, and act on any different result. Our chosen limit is 1 hour. This plugin has had a `pass` scan before, so at the limit we leave it and try later. A plugin that never had a version with a `pass` or `warn` scan would get a new scan at that point.